**Moving a HIPAA-ready organization**

Gwen is Primary Owner of a HIPAA-ready Claude Enterprise organization that's moving to Claude Desktop on 3P, the desktop app running on a third-party provider. While drafting staff instructions, she finds she can't let members export their own data.

That's expected. In a HIPAA-ready organization, member data export can't be turned on, and importing history depends on it. Her users therefore can't import claude.ai chats or projects, and she should leave that step out of the instructions.

One part of the import wizard remains useful. Users can still import Cowork and Claude Code sessions already on their computer, provided import isn't limited to specific organizations. If an admin sets `allowedOrganizationUuids` under `claudeAiImport`, import from earlier local sessions is turned off as well.